A copywriter is hunting for the message where a client approved a tagline. She remembers the tagline word for word, keeps getting hits about an unrelated draft, and also wants to catch several forms of one word.

Three text matching tools in the slack-search skill, from the partner-built Slack plugin in anthropics/knowledge-work-plugins, fit these needs:

```
"exact phrase"   match an exact phrase
-word            exclude messages containing a word
wild*            wildcard matching
```

Putting the tagline in double quotes matches it as a phrase. A minus sign before a word, such as `-draft`, removes Slack messages that contain it. An asterisk at the end acts as a wildcard, with one condition: there must be a minimum of 3 characters before the `*`. A stem of two letters is too short, so she needs at least three.